A database engineer who is used to declaring every column as integer, text or date starts drafting the list of variables for a chart review. He looks for the place to declare each data type and finds none.

He is working with clinical-note-extract, a skill in the healthcare plugin of Anthropic's anthropics/healthcare repository on GitHub, and its extraction schema has no `type` enum. Each variable gets one entry with up to three keys: `desc`, which is required, and `finding` and `check`, which are optional. The description says what to look for, and the value comes back as whatever primitive the note stated: a string, a number or null. An entry that uses all three keys looks like this:

```json
"primary_dx": { "desc": "primary diagnosis as the clinician stated it",
                "finding": true,
                "check": {"kind": "terminology", "via": "icd10cm"} }
```

Those three keys are the whole contract.